A Claude Enterprise organization with no Admin API key can still sign out a member whose device has gone missing. After handling the identity provider first, an owner opens claude.ai organization settings, goes to the Members page and chooses **Sign out everywhere**, which replaces the API's email lookup and `sign_out` request. If the missing device is the owner's own, that action won't apply to their account, and their account settings in claude.ai are the place to sign out.